`Objects: list`, a method of the Google Cloud Storage JSON API, is how you get alerts for new Safety Case and Safety Notice files in a Google Cloud Storage Case bucket for Enterprise Frontier Safeguards (beta). Call it on a schedule for `<organization ID>/review-cases/` and `<organization ID>/review-notices/`, and alert on each new object. The leading folder is there because, in a bucket set up with the Terraform file from the Claude Console, every path begins with a folder named after your Anthropic organization ID.